`experimental-claude-tag-2026-10-21` is the beta header required by Claude Tag API endpoints added on December 22, 2026. Those endpoints manage a Claude Tag Bundle's service credentials and the domains that it allows or blocks. They are in beta for Claude Enterprise organizations. An existing Enterprise Admin API key can make these changes if it has the `write:claude_tag` scope.